Slack channels can be named directly in a prompt that asks Claude for a company newsletter. Claude Academy's example reads: "Pull information from relevant channels in my Slack, such as #company-announcements, #product-updates, #leadership, and any other channels where major decisions happened." The named channels tell Claude where to look, and the closing phrase extends the search beyond that list. The Slack connector has to be enabled in Settings > Connectors for Claude to read these channels.